**Claude Code with a Claude Console API key under the BAA**

Claude Code used with a Claude Console API key is eligible under Anthropic's Business Associate Agreement (BAA) only when zero data retention (ZDR) is enabled. ZDR is for qualified accounts, so not every account has this option. The rule is narrower than the one for Claude Code in the terminal via Claude Enterprise sign-in, which can qualify either through ZDR or through the HIPAA configuration that a Primary Owner applies.